On her first week at an advisory firm, an intern opens a forecast workbook and sees numbers in three different colors. She needs to know which cells she may type into. The 3-statement-model skill in Anthropic's anthropics/financial-services repository (model-builder plugin) explains that templates use visual cues, namely font color and cell shading, to separate input cells from formula cells. Input cells hold entered values, while formula cells calculate results. The common convention is blue font for inputs, black font for formulas, and green font for links to other sheets. The skill has Claude look for these cues while analyzing a template, before entering any data, because its data entry rule is to edit only input cells. The skill calls the colors common conventions, so a particular template's own cues still need to be identified.